While testing a prompt, a developer may want to print a Claude API message in JSON form rather than as a Python object. Messages in the Anthropic Python SDK are Pydantic models, and the SDK gives them a helper that serializes the model to JSON in one call. That helper is `to_json()`, invoked on the message itself.

```python
message = client.messages.create(...)
serialized = message.to_json()
print(serialized)
```